The **Tools** tab of the Inspector, the side panel in the Console session viewer for Claude Managed Agents, lists every configured tool with its call counts, failures and median duration, and lets you jump to any call. The **Threads** tab reports status, context size and cost per thread, charts context size for the current thread, and lets you switch threads. The viewer is restricted to Developers and Admins.